**Reusing an open-ended product schema**

An online furniture shop already has a JSON schema for its catalog. It was written loosely so that merchants could attach extra fields, and the nested dimensions object says nothing about extras at all. A developer wants Claude to fill this shape from supplier descriptions.

Structured outputs in the Claude API, which hold a response or a tool input to a schema, need closed objects. Every object must set `additionalProperties: false`, and no other value for that keyword is supported. The rule covers nested objects as well as the top level:

```json
{
  "type": "object",
  "properties": {
    "title": {"type": "string"},
    "dimensions": {
      "type": "object",
      "properties": {"width_cm": {"type": "number"}},
      "additionalProperties": false
    }
  },
  "additionalProperties": false
}
```

Any merchant field the shop wants Claude to fill is listed under `properties` by name.